**New tunnel token copied from the Claude Console after rotating. How does it get into the Kubernetes cluster running my MCP tunnel?**

For a tunnel installed with Anthropic's Helm chart without programmatic access, it takes two commands. The first writes the token into the `mcp-tunnel-token` Secret under the key `tunnel-token`, and the second restarts the Deployment to apply it:

```bash
kubectl -n mcp-tunnel create secret generic mcp-tunnel-token \
  --from-literal=tunnel-token='eyJ...' --dry-run=client -o yaml | kubectl apply -f -
kubectl -n mcp-tunnel rollout restart deploy/mcp-tunnel
```

Substitute your token for `eyJ...`. Run both right away, because the previous token became invalid when you clicked **Rotate token**, and a pod that restarts with it before the rollout completes cannot reconnect. MCP tunnels on Claude Platform are in research preview.